A wedding planner has vendor quotes scattered across dozens of emails. Every evening she opens them one at a time and retypes prices and delivery dates into a spreadsheet. One florist writes in paragraphs, a caterer sends a bulleted list, and the band answered in a single line.

Claude fits this job because it connects to external tools such as email and reads the information at its source. It processes multiple unstructured documents simultaneously, extracts specific data even when the formats vary, and turns that data into outputs such as spreadsheets that can be used immediately.

For a Gmail inbox, the planner enables the Gmail integration in Claude's connectors directory and toggles it on in the chat bar. She then tells Claude which details to pull from the vendor messages and asks for a spreadsheet of the results.